**I'm new to the Claude API and writing my first request to put a service account in a workspace. What goes in the URL, what goes in headers, and what goes in the body?**

For Add Workspace To Service Account (`POST /v1/organizations/service_accounts/{service_account_id}/workspaces`), the inputs are split like this:

- **Path:** `service_account_id`, a string holding the ID of the service account.
- **Header:** `anthropic-version`, an optional string.
- **Body:** `workspace_id`, the tagged ID of the workspace you are adding the account to, and `workspace_role`, the role to assign in that workspace.

```json
{
  "workspace_id": "workspace_id",
  "workspace_role": "workspace_admin"
}
```

You also have to authenticate with an OAuth access token that has the `org:admin` scope. Admin API keys are not accepted here.